**Working with one person's workspace membership from TypeScript**

A single workspace membership is addressed by a path holding a workspace ID and a user ID, and the Anthropic TypeScript SDK puts the user ID first in the call. Ending the membership is a DELETE that gives a `MemberRemoveResponse`, written as `client.organization.workspaces.members.remove`. Changing it is a POST written as `update`, and looking it up is a GET written as `retrieve`; those two give a `WorkspaceMember`. A params object follows the user ID in every call, the lookup included.

```
// DELETE /v1/organizations/workspaces/{workspace_id}/members/{user_id}
client.organization.workspaces.members.remove(userID, { ...params })

// POST /v1/organizations/workspaces/{workspace_id}/members/{user_id}
client.organization.workspaces.members.update(userID, { ...params })

// GET /v1/organizations/workspaces/{workspace_id}/members/{user_id}
client.organization.workspaces.members.retrieve(userID, { ...params })
```